**Seeing `model_rate_limited_error` and `model_overloaded_error` on workflow thread streams. Which of the two is the fatal one?**

The error type doesn't decide that; `retry_status.type` does. In Claude Managed Agents (beta), each agent in a workflow run (the execution of an agent-written, multi-agent program) works in a thread. That thread's own stream can get a `session.error` when one of its model requests is rate limited or the model is overloaded. For either type, read the retry status:

- `retrying`: the server is retrying the request, and the thread is still working.
- `exhausted`: the thread has failed.

A `model_overloaded_error` with `retrying` therefore comes from a live thread, and the same type with `exhausted` comes from a failed one.